**Restarting suspended MCP webhook delivery**

When POSTs to a callback URL fail repeatedly, an MCP server can suspend delivery for that webhook subscription. The client revives it by refreshing: a successful repeat of `events/subscribe` tells the server that the client is alive, and retries of pending events resume. In the MCP Events Extension (SEP-3415, created 2026-10-05), the suspended state shows up as `active: false` within `deliveryStatus`, and the refresh sets `active` back to `true`.